A plant whose system has no MCP server still learns how that system might be reached. The Claude for Manufacturing plugin gives the registry's access tier for the kind of system involved (REST API, OData, SQL or export) and says what the plant would have to supply for `custom-connector` to build on it: an API user, a read-only database view or an export path, for example. The plugin's sample row for Epicor Kinetic shows "REST API (registry, tier 3)" and asks for an API user with read access to jobs and parts. This is rung three of the `onboarding` skill's Connector options step.